Every dawn, an orchard cooperative's manager pastes forecast pages into a script by hand so that Claude can comment on frost risk. She would rather have it look things up itself and print its answer as it is written.

The web search tool combined with Messages API streaming covers both wishes. In the Python SDK, `client.messages.stream(...)` is opened in a `with` block on an `anthropic.Anthropic()` client, and the search tool is listed in `tools`:

```python
client = anthropic.Anthropic()

with client.messages.stream(
    model="claude-opus-5-6",
    max_tokens=1024,
    tools=[{"type": "web_search_20250305", "name": "web_search", "max_uses": 5}],
    messages=[
        {"role": "user", "content": "What is tonight's forecast for Yakima, WA?"}
    ],
) as stream:
    for text in stream.text_stream:
        print(text, end="", flush=True)
```

The request runs on Claude Opus 5.6. Looping over `stream.text_stream` yields the text in pieces, and `end=""` with `flush=True` prints each piece immediately without adding line breaks.